**Debugging transactions and tracking payments with Claude**

Debugging a transaction, following payment flows while they are live, managing settlements and analyzing how a business is performing are all payments tasks that a Claude marketplace listing assigns to Claude. Claude takes them on through a connector, with the user working in natural conversation. The listing that names these four tasks belongs to the Cashfree connector.